**Runbook: an email about your Claude saved logins that you don't recognize**

Saved logins are website credentials that Claude uses to sign in for you in its browser. They are in beta and rolling out gradually on Pro, Max, and Ultra plans in the US. A login set to "Always allow" lets Claude sign in without asking you first.

*Know which emails are sent.* Anthropic emails you when:

- a passkey is set up for your logins,
- a login is set to "Always allow,"
- a login is removed,
- you select "Start over" after losing your passkey, which deletes the logins it locked.

You also get an email about once a month for each device that uses a login, and up to once a day when a scheduled task signs in.

*Respond to activity you don't recognize.*

1. Open Settings > Account and select "Log out of all devices." From then on, Claude asks before using any login set to "Always allow."
2. Remove the login.
3. Change your password on that website.

*Close open sessions.* Removing a login doesn't sign Claude out of a site where it is already signed in. Ask Claude to sign out, or take control of the browser and do it yourself. Deleting the chat isn't a substitute: that clears only the cloud browser for that chat, not Claude Duet's browser or the built-in browser in Claude for Mac.

*Account for missing devices.* If you lost a device along with your passkey, log that device out in Settings > Account, since it may still be able to use your saved logins.